The presentation pass is a stage of the math-olympiad plugin, a competition math solver in Anthropic's claude-plugins-official GitHub repository. The plugin's reference file `presentation_prompts.md` describes it. Once a proof has been verified correct, a fresh agent, "one who didn't sweat through the discovery", looks for the cleanest way to say it. The file's reason for switching agents is that "the discoverer is too attached to the scaffolding", meaning the machinery built while searching for the proof.